Code that references a PDF by URL on the Claude API needs a change when it moves to Amazon Bedrock, because there the PDF must arrive as base64-encoded data. The same holds for Amazon Bedrock (bedrock-runtime) and for Claude Models on Google Cloud (Google managed). Similar names can mislead here: Claude Platform on AWS and Claude Models on Google Cloud (Anthropic managed) do not have this restriction. PDF support is stable on all six platforms, and the difference among them is the base64-only condition.